# A conversation about an issuer with internal-only discovery

Two engineers are registering their company's identity provider for Workload Identity Federation, so that services can trade its JWTs for Claude API access tokens.

**Priya:** Our discovery document is served only inside the network. The JWKS, the file with our public signing keys, is on a public host. Does that rule us out?

**Tomás:** No. The issuer's `jwks` field has a `type` of `discovery`, `explicit_url` or `inline`. The default is `discovery`, but our case is what `explicit_url` is for. It also covers providers with no discovery document at all.

```json
{ "type": "explicit_url", "url": "https://keys.example.com/jwks.json" }
```

**Priya:** Should I add `discovery_base` too, as a fallback?

**Tomás:** You can't. Each type has its own companion fields, and they are mutually exclusive.

**Priya:** The key host uses a certificate from our private CA.

**Tomás:** Then supply the optional `ca_cert_pem` string. Both `explicit_url` and `discovery` accept it.

**Priya:** Our `issuer_url` is an internal address. Won't Anthropic fail to reach it?

**Tomás:** In this mode Anthropic never connects to it. It fetches keys from `url` and treats `issuer_url` as a string to compare with the token's `iss` claim.

**Priya:** So its exact spelling hardly matters.

**Tomás:** It matters completely. The two must agree byte for byte: scheme, port, trailing slash. Our tokens say `https://idp.internal:8443`, and dropping the port from the registration would fail verification.

**Priya:** If exchanges fail later, how do I test the keys?

**Tomás:** For `explicit_url`, fetch the JWKS URL directly. A `discovery` issuer is tested by fetching `<jwks.discovery_base or issuer_url>/.well-known/openid-configuration` over public HTTPS on port 443 and confirming that `jwks_uri` resolves. For `inline`, you confirm that the signing key hasn't rotated since the keys were registered.